While cleaning up after a database restore, a developer at a solar installer tries to archive old quote-drafting sessions, and two of them refuse. One is `running`. The other is `idle` with a message waiting. Her first idea is to interrupt both.

In self-hosted Claude Managed Agents, a `running` session refuses both archive and delete, and an `idle` session with a queued message can refuse the archive. Interrupting is the riskier fix, because the agent can then answer a queued message again.

She should pause the session's agent and retry the archive or delete when the agent is `paused`. If she read the agent list before the restore, and she neither noted that agent as `pausing` or `paused` nor archived it, she unpauses it after the last archive and delete.